**Q: I've done plenty of OAuth work, and I'd expect a write scope to include reads. Does Zoom's `sip_phone:write:admin` cover listing SIP phones too?**

It isn't listed that way. In the classic OAuth scopes reference in the Zoom plugin (anthropics/knowledge-work-plugins), `sip_phone:write:admin` is described as "View and manage all users' SIP phone information", yet its associated APIs are only Enable SIP phone, Update SIP phone and Delete SIP phone. List SIP phones appears under `sip_phone:read:admin`, where it is the sole API and the description is "View all users' SIP phone information". The third scope, `sip_phone:master`, applies to sub accounts and is associated with all four APIs: list, enable, update and delete.